**Q: What do I get back when I retrieve a project tag key from the Claude API? I want to know the shape before I write the parser.**

Get Project Tag Key (`GET /v1/organizations/apps/project_tag_keys/{project_tag_key_id}`) returns a `BetaProjectTagKey` object, which represents one tag key the organization defined in claude.ai. An example 200 response:

```json
{
  "id": "id",
  "allow_any_value": true,
  "allow_on_chats_and_sessions": true,
  "archived_at": "2019-12-27T18:11:19.117Z",
  "created_at": "2019-12-27T18:11:19.117Z",
  "key": "key",
  "type": "project_tag_key"
}
```

Here `allow_any_value` and `allow_on_chats_and_sessions` are both true, `archived_at` and `created_at` are timestamps, and `type` is `"project_tag_key"`. The endpoint is part of the Admin API for project tags, in beta for eligible Claude Enterprise organizations, and requires the header `anthropic-beta: ce-project-tags-2026-10-09`.